A team lead is about to base her company's native Windows calling client on sample code and wants a list of the small rough edges to clean up first.

The production quality review in the Zoom plugin's "UI Integration Guide for Zoom Video SDK Windows", part of Anthropic's knowledge-work-plugins repository, lists three low-severity issues in the native C++ sample, ZoomVideoSDK.Win32. First, `main.cpp` has a global pointer without thread safety; the guide recommends using a mutex or making the pointer thread-local. Second, the sample makes an arbitrary `Sleep(100)` call after initialization, and the guide recommends a callback-based readiness check in place of the fixed wait. Third, `main.cpp` has no `WM_DESTROY` handler, so the guide says to add cleanup in `WM_DESTROY`. These three sit alongside one medium-severity issue, setting `audioOption.connect = true` during join.